**How Claude Tag detects duplicate domain entries**

Two domain entries in one Bundle count as duplicates when their `match` and `action` are the same. Reordering the lists in `match` doesn't make them different. If a request to the Claude Tag API (a beta for Claude Enterprise organizations only) would produce such a duplicate, it fails with HTTP `409`, and `error.details.domain_id` identifies the entry that was already there. Domain entries allow or block hosts, and error messages call them Bundle Domains. The code for this conflict is `domain_already_exists`.